**I run IT operations for a big device fleet. Am I right that Tanium Cloud claims to show the whole fleet in real time, regardless of size?**

Yes, that is the claim. Tanium Cloud's listing in the Claude Marketplace says that Tanium gives IT and security operators "accurate, real-time visibility and machine-speed control over every endpoint at any scale." Among the things it says a customer can do is get a real-time view of the entire endpoint estate, meaning all of the organization's managed devices, in seconds. The claim therefore has two parts: seeing the state of every endpoint, and controlling those endpoints at machine speed. Both statements are the listing's own description of the product.